No setup token will be issued for a sawmill's connection between Claude Enterprise and its lumber-grading MCP server, so the developer must produce the signing authority by hand. The MCP tunnel option "Your own CA" covers a deployment that can't have a setup token or access to `api.anthropic.com`. You create a certificate authority (CA) for this tunnel only, and its key ends up in the deployment.

With OpenSSL 3, run this in a new, empty directory:

```bash
(umask 077; openssl req -x509 -newkey ec -pkeyopt ec_paramgen_curve:secp384r1 \
  -pkeyopt ec_param_enc:named_curve -nodes -sha384 -days 1825 -keyout ca.key -out ca.crt \
  -config <(printf '%s\n' '[req]' prompt=no distinguished_name=dn x509_extensions=ca \
    '[dn]' 'CN=MCP Tunnel CA' '[ca]' basicConstraints=critical,CA:TRUE,pathlen:0 \
    keyUsage=critical,keyCertSign,cRLSign subjectKeyIdentifier=hash))
```

The output is `ca.crt` and `ca.key`. This CA lasts 5 years, and it has to be replaced more than 90 days before it expires, a date worth putting on the team calendar now.